# Questions about unexpected behavior in the Chat SDK × Managed Agents quickstart

These answers cover `managed-agents/chat-sdk` in `anthropics/claude-quickstarts`, a browser research analyst backed by Claude Managed Agents.

**Why do the logs show a `repl` tool that was never enabled?**
It is programmatic tool calling, built into the toolset. The agent writes short scripts composing the tools that were enabled, for example `await web_search(...)` in a loop. Those scripts execute inside the same session sandbox.

**Is there a `configs` entry for `repl`?**
It cannot be configured individually. Per-tool `configs` cover these names:

```
bash, edit, glob, grep, read, web_fetch, web_search, write
```

**Does the beta header have to be set by hand for token previews?**
The SDK adds the standard `managed-agents-2026-04-01` header itself. Under that header, `@anthropic-ai/sdk` sends the `event_deltas` query param, which requests text fragments while a message is being written, and provides the `accumulateManagedAgentsEvent` helper. This quickstart uses version 1.0 or later.

**The SDK is current, so why does every reply still appear all at once?**
The quickstart's `skill.md` attributes this to an organization-level gate: streaming was enabled organization by organization during the rollout of the 2026-07-01 update. Where the gate is absent, `event_deltas` is silently ignored and no `event_start` event is sent, so replies post whole. The rest of the quickstart keeps working, and the cause lies with the organization's setting and not with the code.